Redirects are the risk to weigh before exposing a private IP address to a self-hosted Claude Managed Agents server. Once the address is allowed, the other Model Context Protocol (MCP) servers on the allowlist are able to send requests its way by redirecting them. If you don't trust all of those servers, keep the private address out of `mcp.allowed_hostnames` in the settings file.